Claude was making research more interdisciplinary, according to Sarah Kummerfeld, Chief Scientific Officer of the Garvan Institute of Medical Research. In Anthropic's customer Q&A she noted that research becomes very focused very quickly, with people working on a single gene. Claude, she said, lets an individual person interrogate knowledge from many different fields, including areas well outside that researcher's wheelhouse. She said this wasn't possible when a human expert had to be found in every one of those fields.